For a thesis chapter, a finance graduate student is comparing a stock's past performance with the path of the wider economy. He needs the share's price history and an economic series, but he knows the series only by a rough description, not by its code.

Both sit in the Quantitative Analytics category, `~~qa`, of the LSEG Financial Analytics Plugin's tools on LSEG's LFA MCP Server. The `qa_historical_equity_price` tool returns historical equity prices with OHLCV (open, high, low, close and volume), total returns and beta. The `qa_macroeconomic` tool is a macroeconomic indicators database that can be searched by mnemonic, the short code, or by description, so his rough wording gives him a way in. It retrieves either latest values or time series, and his comparison over time calls for the time series.